Grace, a backend developer, wants application code that sends web requests directly, and she wonders whether a Preset plugin that her colleague uses for shell scripts would cover her task too. That plugin is Preset CLI Skills, from the Claude marketplace, and its listing rules her case out. It says to use the plugin only for CLI (command-line interface) workflows, meaning shell, scripting, and CI/CD work driven by the `sup` tool. Two exclusions follow. The plugin is not for MCP-only work, where everything goes through the Model Context Protocol. It also should not be used "as a substitute for direct API calls when the user wants HTTP/SDK code." Grace is asking for HTTP code, so she needs direct API calls. Her colleague's shell scripts built around `sup` stay within the plugin's stated scope.